**A pet intake form where the microchip number can be blank**

Many animals arrive at a shelter without a microchip, so the developer of its intake app marked that field `nullable` in a strict tool, which is a tool sent with `strict: true`. After a switch to Claude Sonnet 5.6, the request returns a 400 error.

With strict tools or structured outputs, Claude Sonnet 5.6 rejects most keywords that aren't part of JSON Schema. Remove them. For `nullable`, list the original schema and a null type in an `anyOf`.

Before:

```json
{ "type": "string", "nullable": true }
```

After:

```json
{ "anyOf": [{ "type": "string" }, { "type": "null" }] }
```

Take care with intake chats that are already underway. Changing a tool's schema in a running conversation counts as an edit to earlier turns, and such edits return errors by default on Claude Sonnet 5.6.